A quarterly upgrade is due for an event-production company's run-of-show generator, which continues long documents after they stop. It runs on `claude-sonnet-5`, and the developer needs to know which replacement models keep that behavior available.

The generator depends on Resumable Messages, a beta feature enabled with the `resumption-2026-10-08` header. These models support it:

- Sonnet: `claude-sonnet-5`, `claude-sonnet-5-5`, `claude-sonnet-5-6`
- Opus: `claude-opus-4-8`, `claude-opus-5`, `claude-opus-5-5`, `claude-opus-5-6`
- Fable: `claude-fable-5`, `claude-fable-5-1`, `claude-fable-5-2`
- Mythos: `claude-mythos-5`, `claude-mythos-5-1`, `claude-mythos-5-2`
- Haiku: `claude-haiku-5-5`

Moving to `claude-sonnet-5-6` stays within the supported set, and so does a jump to `claude-fable-5-2` or `claude-opus-5-6`. For a Haiku option, `claude-haiku-5-5` is the single supported model.